**Q: Nothing in my local MCP setup is malicious or tampered with. I just use a bridge to reach remote servers. What could still go wrong?**

A legitimate, unmodified component can still be an attacker's way in if it has a vulnerability. That holds for local Model Context Protocol (MCP) servers and for bridges, the local programs that connect stdio clients to remote servers.

Such bridges have had critical flaws that were triggered by nothing more than connecting to a malicious endpoint. Local developer tools listening on a port have also been exploited directly from a web page. Confirming that a component is genuine doesn't remove this kind of risk, so limit the privileges it runs with.